On the train to a client meeting, Fatima remembers that she needs competitor prices collected from several websites. Her laptop is back at the office, and she assumes Claude's web browsing will have to wait until she is sitting at it.

It doesn't have to. Users can start browser tasks from the web or from their phone, not just from the desktop app. The built-in browser, which runs in the side panel of Claude Desktop on macOS, Windows, and Linux (beta), is also available on web and mobile while the desktop app is online. If Fatima left Claude Desktop open and online on her office computer, she can start the task from her phone. On Team and Enterprise plans, her organization must also have **Built-in browser** turned on. Web tasks consume more usage than regular chats.